**Q: What format does chat history take in the Claude Messages API? My app sometimes has two user messages in a row. Also, is there a length limit?**

History goes in the `messages` body parameter of `POST /v1/messages`. It is an array of the prior conversational turns, and each entry must be an object with a `role` and `content`:

```json
[
  {"role": "user", "content": "Hello there."},
  {"role": "assistant", "content": "Hi, I'm Claude. How can I help you?"},
  {"role": "user", "content": "Can you explain LLMs in plain English?"}
]
```

Claude models are trained on alternating `user` and `assistant` turns. Consecutive `user` turns, or consecutive `assistant` turns, are combined into a single turn, so your two user messages become one. A single request can contain at most 100,000 messages.